Lena wrote one generic helper that adds, edits and removes the Slack entries in her nonprofit's Claude setup. It works for channels, but the add and remove branches have nothing to call when she points the helper at whole workspaces.

The two Claude Tag resources are not symmetrical. In the Anthropic TypeScript SDK, the beta resource `client.beta.organization.claudeTag.slackWorkspaces` has no `create` and no `delete`, whereas `slackChannels` has both. Workspaces offer three methods: `retrieve` (GET) and `update` (POST) on `/v1/organizations/claude_tag/slack_workspaces/{id}`, and `list` (GET) on `/v1/organizations/claude_tag/slack_workspaces`.

```typescript
await client.beta.organization.claudeTag.slackWorkspaces.list({ ...params });
await client.beta.organization.claudeTag.slackWorkspaces.retrieve(id, { ...params });
await client.beta.organization.claudeTag.slackWorkspaces.update(id, { ...params });
```

The listing returns `BetaClaudeTagSlackWorkspacesPageCursor`, and the other two return `BetaClaudeTagSlackWorkspace`. Lena's helper should therefore limit workspaces to reading and editing.